**Session budgets with async tools**

A session budget limits the cost of a Claude Managed Agents (beta) session and is set in the request that creates the session. With async tools, where the agent makes tool calls from scripts that it writes, the server checks the budget at two points: before each model request, and when a script makes a call. Work that is already open can continue at the cap, so the session's list cost can end up above the budget.